A staging note written by the merchant agent in Anthropic's commerce-agents repository should say nothing about margin. The before, after and impact numbers (`margin_before_pct`, `margin_after_pct`, `margin_impact`) are supplied by the record of the staged change, while the listing's `margin_pct` is supplied by pricing context from `get_pricing_context`. Claude's job is to repeat these values, not to work them out itself, according to the pricing-promotions skill.